**Riding out a database failover**

A brief Postgres failover need not interrupt developers already signed in to a Claude apps gateway, provided replicas stay ready until it finishes. Give them a grace period exceeding the failover's length, such as 300 seconds, and no more than you need. The cost of a generous value appears when spend limits are enabled and enforcement fails open, as it does by default: whatever passes through a still-ready replica goes unmetered while the database is away. On gateway servers running Claude Code v2.1.282 or later, the key is `store.readiness_grace_seconds`.